To stop both the organization's default design system and users' own from applying in Claude Desktop on 3P (third-party mode), and to prevent users from adding or choosing one, an administrator turns `artifactsDesignSystemsEnabled` off. Leaving it unset is not enough, since plugins named in `artifactsDesignSystemPlugins` remain available in that state. Switching it off deletes nothing, and any conversation that already uses a design system goes on using it.